**Q: I copied `export COMPOSE_FILE=docker-compose.yml:docker-compose.egress.yml` into my terminal for a rollback, but our directory also has a `docker-compose.override.yml`. Is the line fine as it is?**

Not for your stack. That line is an example for a self-hosted Claude Managed Agents stack made of the main file plus one extra file, `docker-compose.egress.yml`. When a stack uses extra Compose files, `COMPOSE_FILE` has to list every file, and that includes `docker-compose.yml` and any `docker-compose.override.yml`. Add your override file to the colon-separated list, and keep the egress file in it only if your stack uses that file. In the same terminal, run `unset ANTHROPIC_BASE_URL ANTHROPIC_API_KEY ANTHROPIC_AUTH_TOKEN` so that the server doesn't use those values for model calls, and export `COMPOSE_PROJECT_NAME` if your project has a custom name.